**Decision guide: installer format and install folder for Claude Desktop on macOS**

Installing Claude Desktop on a Mac involves two choices, the file to install from and the folder that holds the app.

**Which file?**

- Choose `.pkg` when deploying for an organization. It is the standard macOS installer package and the recommended format for enterprise deployment, such as a rollout run by an administrator on a Team or Enterprise plan.
- Choose `.dmg` when a drag-and-drop installation is wanted. It is the other available format, and it is not the one recommended for enterprise.

**Which folder?**

The app can sit in the user's Applications folder, `~/Applications`, or in the system Applications folder, `/Applications`. The two paths differ only by a tilde, yet they lead to different update permissions.

- `~/Applications` suits people who have no administrator privileges on their Macs and are expected to update Claude Desktop themselves. A copy in the user folder can be updated without those privileges.
- `/Applications` asks more of the person updating, who needs administrator access and write permissions to `/Applications`, `Claude.app` and all contained files.

**Putting the choices together**

An IT team that is asked to deliver Claude Desktop across the company should start from the `.pkg`. The same team should settle the folder question by asking who will perform updates and whether those people are administrators. If someone later reports being unable to update, the install folder is the thing to look at.